The Customer.io connector guides Claude through complex work with two aids. The first is a set of skills kept current on the server, accessed with the tools `cio_skills_list` and `cio_skills_read`. The second is schema lookup, provided by `cio_schema`. Together they help with tasks such as automation wiring, segment conditions, and email design, and the guidance is scoped to the account's plan.